Wanting faster maintenance restarts, an engineer at a gym franchise considers cutting the wait times on the containers that connect the class-schedule server to claude.ai down to ten seconds each.

In the Docker Compose stack for an MCP tunnel in Claude Enterprise, those waits are tied to settings in the config files. Each service's `stop_grace_period` is longer than that service's own shutdown setting:

```yaml
mcp-proxy:
  stop_grace_period: 35s
tunnel-client:
  stop_grace_period: 70s
```

The proxy's 35s exceeds `shutdown_timeout`, which is `30s` in the reference `config/mcp-proxy.yaml`. The tunnel client's 70s exceeds `drain_timeout`, which is `60s` in the reference `config/tunnel-client.yaml`. Ten seconds would fall below both. The engineer leaves the grace periods at 35s and 70s, and compares each pair again whenever either config file changes.